Evan Magnussen, platform engineering manager at Garner Health, said that the research-heavy stages of the company's standardized software development lifecycle weren't possible before Claude Code's auto mode. In auto mode, a classifier evaluates each action an agent wants to take and blocks those that look potentially harmful, so the user is not asked to approve every command. His claim was reported in Anthropic's August 7, 2026 article "Running auto mode in production."